Slides for a meeting-minutes app's migration review have room for one cost number, and the engineer is torn between a dollar figure per run and "X% cheaper than what we run today". When comparing Claude model × effort combinations (cells), the ratio is the more robust choice, provided both cells were costed on the same billing basis. Absolute figures depend on how the ledger counts cache reads and writes, which can differ between an eval harness and the Claude API's billing.

Ratios can still shift a little. In one measured migration, the winning cell read -43% against the old-model baseline on the harness's own token ledger and about -40% with both arms re-priced the way the API bills cached tokens. The arms compared like-for-like either way. The engineer should present the ratio and name its basis.